`handle_user_query(query, collection)` is the Python function that runs the last step of the Claude Cookbook tutorial "How to build a RAG system using Claude and MongoDB", published March 6, 2024. RAG (retrieval-augmented generation) means fetching relevant documents and passing them to a model as context. One call to this function does both halves: it runs a vector search over the MongoDB collection of tech news articles, then sends the query and the results to `claude-opus-5-5`. The caller only sets a query string and unpacks the result.

```python
query = "Give me the best tech stock to invest in and tell me why"
response, source_information = handle_user_query(query, collection)
```